"Your own server certificate" is the certificate option for a Claude Enterprise MCP tunnel in which you issue the proxy's certificate and point `serverCertSecret` in the Helm `values.yaml` at it. Under this option the deployment runs neither a setup component nor a renewal job. Renewing the server certificate before it expires is your task.